Two siblings are going abroad together and plan very differently. The older one, a nurse, wants her days arranged months in advance around her shift schedule. The younger one, a freelance illustrator, prefers to decide over breakfast. Their notes are scattered across messages and scraps of paper.

GetYourGuide's plugin in the Claude marketplace describes itself as serving both habits. According to its listing, it helps a traveler plan a trip in three ways: "build your itinerary, find inspiration, and organize everything in one place." An itinerary is the day-by-day plan of a trip. GetYourGuide says this applies whether someone is booking ahead, like the nurse, or looking for last-minute ideas, like her brother. Either of them can start from the plugin's page on claude.com and choose "Add to Claude".